Plan output from the Anthropic Terraform provider, which is in beta, displays the same values that Terraform writes to its state, and state keeps everything you configure in plain text. Those values also appear wherever the plan is posted, including pull-request comments and CI logs. Terraform's sensitive marking changes the display only: a sensitive value is hidden in plan output, and Terraform still stores it in state. The provider's write-only arguments, such as vault credential secrets, are the exception, since Terraform never stores them in state or plans.